`client.beta.sessions.create()` requires exactly two fields in Claude Managed Agents. `agent` refers to a previously created agent, and `environment_id` is the ID string of an environment, the template from which the session's container is provisioned. Everything else, including `title`, `resources`, `budget` and `metadata`, may be left out. In TypeScript the call can be one line:

```ts
const session = await client.beta.sessions.create({ agent: agent.id, environment_id: environmentId });
```